**Listing scheduled meetings in Zoom Revenue Accelerator**

To get a list of scheduled meetings from the Zoom Revenue Accelerator API, a client sends `GET /zra/scheduled` to the base URL `https://api.zoom.us/v2`. The call carries the operation ID `Listallscheduledmeetings`. In the endpoint reference that the Zoom plugin for Claude keeps in anthropics/knowledge-work-plugins, no other operation shares its group: it is the only entry under the tag named ScheduleMeetings.